# Worked example: macOS permissions for a Claude Code background session

Mina uses macOS 15. She opens Claude Code's agent view with `claude agents` (the feature is in research preview) and dispatches a background session, a conversation that runs without a terminal attached. Its job is to read a CSV file from `~/Downloads` and send results to a test server on her local network.

**First failure: `Operation not permitted`.** Her terminal can read the file, yet the session can't. On macOS the background session host is its own process, and it asks for protected folders such as `~/Desktop`, `~/Documents`, and `~/Downloads` separately from the terminal. Mina opens System Settings, goes to Privacy & Security > Files and Folders, and looks for the entry to grant. Enabling Full Disk Access for the entry would also work.

No row is called Claude Code, so she checks for the other possible label: the path or file name of the `claude` binary. That file name can be a version number, and she finds `2.1.316` and grants it access.

**Second failure: `connect: no route to host`.** The upload command succeeds in her terminal. On macOS 15 and later, however, a background session without Local Network permission can fail this way. macOS asks for permission to find devices on local networks, Mina clicks **Allow**, and she replies to the session asking it to run the command again.

**After an update.** Later Claude Code updates and `Operation not permitted` comes back. Mina returns to the permission list, finds a new entry named for the new version, and grants it access too.